**`--transform '{id,name,model}'` with `--format jsonl`**

`{id,name,model}` is a GJSON object projection, a path that builds a smaller object from the named fields. Given to `--transform` on an `ant` CLI list command, it is applied to every item. `--format jsonl` then prints the results as JSON Lines, with one object on each line. The command below lists Managed Agents, a beta resource of the Claude API, and keeps three fields of each agent.

```sh
ant beta:agents list --transform '{id,name,model}' --format jsonl
```